At the last calibration meeting, where managers compare their reviews, another manager asked Nadia what backed her statement that an engineer "showed strong ownership." She had nothing to point to. She also noticed that her review never said whether he had improved on the weak spots raised the cycle before.

Two instructions in a Claude Cowork prompt address these gaps. Asking for "evidence linked for every claim" makes the draft defensible in calibration, since no statement rests on impressions alone. Telling Cowork to draw on "their work this quarter and their last review's growth areas" makes the review track progress over time, so it is more than a snapshot of one quarter. For the second instruction, Nadia puts last cycle's reviews in the working folder she points Cowork at.